A Claude Code user who cannot start Remote Control or a cloud session, use Channels, reach MCP connectors from claude.ai, or run `/design-sync` or `/import` may be connected through Claude Models on Google Cloud (Anthropic managed), the Anthropic-run Claude API accessed via a Google Cloud project. None of those features work with that provider. Server-managed settings and Fast mode in Claude Desktop's Code tab are missing too. More gaps exist, some of them partial, and the feature availability summary shows them under its **Google Cloud (Anthropic managed)** tab.